Rule R1, "Output structure", in the math reference of Anthropic's `k12-lesson-differentiation` skill fixes what Claude produces: "1 cohesive teacher-facing differentiation plan + 3 pure student-ready worksheets. NEVER 3 hybrid per-level lesson plans." The teacher plan covers all levels in a single document, and the worksheets hold student material only. R1 names the hybrid pattern, meaning three per-level documents that each mix teacher notes with student problems, as a specific failure mode.